`/wage-hour-qa` is the command for the wage-hour-qa skill in the employment-legal plugin of Anthropic's anthropics/claude-for-legal repository. It takes a question as its argument, as its header shows:

```
name: wage-hour-qa
argument-hint: "[question]"
```

The skill's description says to use it when the user asks any employment law question. It also lists phrases that signal its use: "what's the rule in [state]", "is this exempt", "do we have to pay overtime for", and "can we classify this as".